**I added `copyOnSelect` and `diffTool` to my Claude Code `settings.json` and nothing changed. What am I doing wrong?**

The keys are in the wrong file. Claude Code keeps a short group of "global config" keys in `~/.claude.json`, and it ignores them in `settings.json`. That group includes `autoInstallIdeExtension`, `claudeInChromeDefaultEnabled`, `copyFullResponse`, `copyOnSelect`, `defaultToAgentsView` and `diffTool`. Take your two keys out of the settings file and save them in `~/.claude.json`:

```json
{
  "copyOnSelect": false,
  "diffTool": "terminal"
}
```

Editing by hand is fine, but Claude Code and the `/config` command write most global config keys for you.